**Q: I'm new to Claude Code in the Desktop app. I want to start a big database migration before I leave work, but I need to shut my laptop down. Will that kill the job?**

It won't if you run the task in a cloud session. When you start the session in the Code tab, open the environment selector, which sets where Claude runs, and select an environment under **Cloud**. Cloud sessions run on Anthropic-managed infrastructure by default, and they continue even if you close the app or shut down your computer. That makes them suited to long-running tasks such as large refactors, test suites, and migrations like yours.